**Active status on the first publish, for invoiced organizations**

**Active** is the status that the Claude Console's OAuth apps page shows for a live Linked billing app, one that any eligible customer can link their organization to. An app normally passes through Anthropic's review before it gets there. When Anthropic invoices the owner's organization for its API usage, no review takes place, and the app is live the moment it is published. Linked billing is part of Claude Platform OAuth, a beta service whose behavior can change.